**After a stolen-laptop sign-out on Claude Enterprise, our Activity Feed shows a fresh login for that user. The employee is now working from a replacement machine. What do I do, and will it disrupt her?**

Send `POST /v1/organizations/users/{user_id}/sign_out` (beta, Admin API) again after 5 minutes. A sign-in that shows up in the Activity Feed or audit log export after the first request calls for a repeat. The same goes if the person was signing in to an app such as Claude Code at the time. When you can't send the request, use **Sign out everywhere** in claude.ai organization settings once more.

It will affect her. The repeat also ends any session she has started since, including one on the replacement machine, so tell her before you send it.